An engineering group already operates its own containers and wants an agent's tools to execute in one of them. Claude Managed Agents (beta) can relocate that part: `bash`, file operations and code run in the group's infrastructure, while Anthropic keeps running the agent loop. The group should therefore plan on hosting tool execution and not the entire agent. The setting that selects this arrangement on the environment, the template a session references, is `config: {type: "self_hosted"}`, known as a self-hosted sandbox.